**Q: Claude Code can't write to `.claude/skills` when I have sandbox mode on. I figured my file permissions were wrong, but they look fine. What gives?**

Your file permissions are probably not the cause. Claude Code 2.1.38, released February 10, 2026, blocked writes to the `.claude/skills` directory in sandbox mode, so the refusal matches an intentional restriction. The block was stated for sandbox mode specifically and concerned writes to that directory. The same release made one other hardening change: it improved the parsing of heredoc delimiters to prevent command smuggling. A heredoc is the shell construct that passes a block of inline text to a command, and the delimiter marks where that block ends.